**Q: I have time-lapse measurements from a wound-healing experiment. Can Claude turn them into something that moves, or only static plots?**

It can animate them. With Claude Science added in Claude, attach data that changes over time, then ask for an animation in plain language. A request such as "Animate how these cells close the wound" is enough. If you have no time-based data yet, ask Claude to run a simulation first and then ask it to animate the result.

Two cautions apply. Animations aren't available in the new version of projects (beta), so start your chat outside such a project. Also, an animation file includes the data it shows, so check it before you share it.